**Side by side: turn 1 and turn 2 of a message thread on `claude-opus-5-6`**

In a message thread (Claude API, beta), the first request creates a short-lived server copy of the conversation and later requests extend it. The table compares the two request types for a support agent written with the Python SDK.

| Field | Turn 1 (create) | Turn 2 (continue) |
| --- | --- | --- |
| `thread` | `{"type": "create"}` | `{"type": "continue", "previous_message_id": first.id}` |
| `messages` | Full conversation | New messages only |
| `system`, `tools` | Sent, with any `cache_control` breakpoints on them | Absent |
| Top-level `cache_control` | `{"type": "ephemeral"}` | The same value |

With `first` as the turn 1 response, turn 2 reads:

```python
second = client.beta.messages.create(
    model="claude-opus-5-6",
    max_tokens=1024,
    cache_control={"type": "ephemeral"},
    messages=[
        {"role": "user", "content": "How long does standard shipping usually take?"}
    ],
    thread={"type": "continue", "previous_message_id": first.id},
    betas=["message-threads-2026-08-12"],
)
```

"Absent" in the table means that the keys are not in the request body. A continue request with `system` or `tools` returns a 400 error, and a `null` value counts as sending the field. The SDK thread helper leaves both out automatically.

The top-level `cache_control` follows the opposite rule. It asks for prompt caching on each turn and has to be repeated, identically, on all requests. A conversation as short as this one may not be cached yet, because caching begins only when the full conversation plus `system` and `tools` reaches the minimum cacheable length.

Turn 3 continues from `second.id`. `first.id` has been used, and each response `id` can be continued only once. A thread only grows at its end, so rewording the turn 1 greeting, or changing `system`, `tools` or `model`, takes a new create request with the full conversation and the new values.